`build_input_prompt(question)` is the Python prompt template in the human-grading example of the Claude Cookbook recipe "Building evals" (March 3, 2024). It returns a single user message containing "Please answer the following question:" and the question wrapped in `<question></question>` tags. The questions come from `eval`, a list of dictionaries that each hold a `question` key and a `golden_answer` key, the latter telling the human grader what to look for.

```python
def build_input_prompt(question):
    user_content = f"""Please answer the following question:
<question>{question}</question>"""
    messages = [{"role": "user", "content": user_content}]
    return messages
```